A credential can come from outside the Claude organization that runs a session and still escape being classed as "another organization's" credential. In Claude Managed Agents (beta), where the Claude API restricts calls from cloud sandboxes with `limited` networking, this holds for both API keys and access tokens, unless the call triggers a Claude Code routine. The condition is that the credential's owner is one of your trusted organizations.